**Following one billed request from start to finish**

In Linked billing (a Claude Platform beta, available on the Claude API), a customer's own Claude organization pays for the Claude usage in your product. Three questions describe any request that your back end bills this way.

*Who makes the call?* A service account does, meaning an account in your Claude organization that belongs to software and not to a person. Only one such account can bill linked customers: the one selected under **Operator service account** on the OAuth app's **Client authentication** tab. Every app needs its own, so an account that already operates one app can't operate a second.

*What proves that identity?* The tab's name can mislead. Client authentication convinces `auth.claude.com`, Anthropic's authorization server, that a request originates from your app, and it does nothing more. For access to the Claude API, the service account authenticates through a federation rule of its own, which is configured separately.

*Which credential goes with the request?* There are two possibilities. The operator can use its own credential and name the customer's user profile. Alternatively, the back end can use that customer's OAuth access token. The token counts as the operator account, yet it can bill only the customer that it was issued for, and it expires within 1 hour.

Requests of the second kind also need a place to run. They all run in a single workspace of your organization, the app's default workspace. The setting is `connection_token_workspace_id`, which the Claude Console shows as **Default workspace for platform auth mode OAuth tokens**. A new app must have it set even when the back end never uses customer tokens.